**Flat-constant metrics in a Claude app eval**

A flat-constant metric is one whose value is identical on every case of an eval. In an eval of a Claude application it deserves the same suspicion as a zero in a column that should never be zero, because it is almost never a real measurement. It signals a fault such as a field-name mismatch, a silent lookup failure, or a fallback default that concealed an exception.